An inspector at a job shop pulls a bracket off the line, writes "part looked wrong" on a rejection note, and hopes the quality engineer can start working out the cause that afternoon. In Anthropic's Claude for Manufacturing plugin, that note would not get far. The ncr-writeup skill, which writes nonconformance reports (NCRs), holds that "Nonconformance is always against a specific requirement, never just 'it looked wrong.'" By that rule, a report citing no requirement is not an NCR at all.

The rule is enforced downstream as well. The plugin's `root-cause-capa` skill blocks when it receives an NCR with no cited requirement, and it points back to ncr-writeup's requirement-citation reference. The inspector's note has to name the specific requirement the bracket failed before the root-cause work can go ahead.